`anthropic-version` is a request header accepted by Get Invite (`GET /v1/organizations/invites/{invite_id}`), the beta Claude API endpoint that retrieves an organization invite by ID. The header takes a string value and is marked optional for this endpoint. The example request in the Claude API reference includes it with the value `2026-10-21`:

```
anthropic-version: 2026-10-21
```